**Q: Checking my understanding of the Claude API's Environments endpoints: a GET on the `work` path lists what's in the environment, and adding an ID gives me details on a single item. Correct?**

Yes, that matches the beta Environments Work endpoints in the Claude API. The two calls are:

```
GET /v1/environments/{environment_id}/work
GET /v1/environments/{environment_id}/work/{work_id}
```

The first is List Work Items, which lists the work items in the environment identified by `environment_id`. The second is Get Work Item, which retrieves detailed information about the one work item identified by `work_id`. The method matters on the second path: a POST to the same URL is Update Work Item, which changes the item's metadata.